# Action URLs for user profiles in the Claude API

The Claude API has an endpoint named Create Action URL. It produces a link that sends a user profile's end customer to the Verification Portal. The request is a POST:

```
POST /v1/user_profiles/{user_profile_id}/action_urls
```

The path has a single parameter, `user_profile_id`. It is a string that identifies the user profile the action is for, and such IDs have the form `uprof_...`. Each link is therefore created for one particular profile, named in the path rather than in the body.

The body says what the link is for. Its `action` parameter, of type `UserProfileAction`, describes the action taken by the person who opens the URL. The documented kind of action is `UserProfileEnrollEndUserAction`, an object whose `type` is `"enroll_end_user"`. With this action, the end-user whom the profile represents enrolls in a program. The complete body is short:

```json
{
  "action": {
    "type": "enroll_end_user"
  }
}
```

In return, the Claude API sends a `UserProfileActionURL` object, which represents a URL to hand to the person who will take the requested action. The object has three fields. `type` is always `user_profile_action_url`, `url` holds the link itself, and `expires_at` says when the link stops working.

Two parties are involved. The developer's application calls the endpoint and receives the link, and the end customer is the person who is given the link and opens it to take the action.